For local development against the Claude API in C#, the key should not be hardcoded. A developer can instead set `ANTHROPIC_API_KEY`, set `ANTHROPIC_AUTH_TOKEN`, or rely on an `ant auth login` profile, and let the Anthropic SDK find the credential by itself. The piece that does this lookup is the default constructor of `AnthropicClient`, called with no arguments and no property initializers:

```csharp
using Anthropic;

// Credentials are resolved from the environment.
AnthropicClient client = new();
```